Ruby 3.2.0 is the minimum version for Anthropic's Ruby library, and later versions qualify as well. An application that meets this requirement gains access to the Claude API once one gem is listed in its `Gemfile`. Bundler writes that entry for you:

```bash
bundle add anthropic
```

The gem named in the command, `anthropic`, is the Anthropic Ruby SDK.